Not every thread in a Claude Managed Agents (beta) session has the same origin. Agents in a multiagent session each work in a session thread of their own, and a workflow run adds threads too. To learn which kind you are holding, test one field for emptiness: `nil` in Ruby, `""` in Go, `Optional.empty()` in Java, `None` in Rust and Python, `null` in the API. Any other value marks a run's thread. The field is `workflow_run_id`.